`session.thread_status_idle` with a `stop_reason` of type `requires_action` is how a Claude Managed Agents (beta) subagent that is waiting on your client shows up on the primary thread, the session-level event stream. The `event_ids` array lists the pending events, `session_thread_id` names the originating thread, and `agent_name` names the agent.

```json
{
  "type": "session.thread_status_idle",
  "id": "sevt_01ABC...",
  "session_thread_id": "sthr_01DEF...",
  "agent_name": "code-reviewer",
  "stop_reason": {
    "type": "requires_action",
    "event_ids": ["sevt_01XYZ..."]
  }
}
```